**Reading blue, gray and red action buttons**

A red action button in the chat of the Claude Agent SDK email-agent demo has the style `danger`, and a gray one has the style `secondary`. A blue button has two possible causes: the agent-created action was given the style `primary`, or it was given no style at all and fell back to `primary`. Under the demo's Actions Specification (v2), the `ActionButton` component makes this choice in TypeScript by indexing its map of CSS classes with the following key:

```typescript
action.style || "primary"
// primary → bg-blue-600, secondary → bg-gray-200, danger → bg-red-600
```